`ANTHROPIC_AWS_WORKSPACE_ID` and `AWS_REGION` set up the `ant` CLI for Claude Platform on AWS:

```sh
export AWS_REGION=us-east-1
export ANTHROPIC_AWS_WORKSPACE_ID=wrkspc_...
ant models list
```

The flag equivalents are `--aws-workspace-id` and `--aws-region`. With this configuration, `ant` signs each request with AWS credentials and sends it through the Claude Platform on AWS gateway. It uses anything the AWS default credential chain finds, such as `AWS_PROFILE`, environment keys or an IAM role. The region comes from `AWS_REGION` by default, with `AWS_DEFAULT_REGION` as the fallback.